An engineer at a construction-estimating startup has just archived a former client's workspace on Claude Platform. His offboarding script now tries to remove the client's record using that same workspace, and it goes nowhere.

Archiving stops all requests through a workspace, so the call needs another route. The record is a user profile, the `uprof_` object representing an end customer. Once every workspace attached to it is archived, send `DELETE /v1/user_profiles/{id}` through a workspace that isn't archived. Should the API still answer `400`, read the message and follow it; it can state how long to wait before retrying.

One leftover may surprise him later. Each archived workspace keeps showing the deleted ID in its `user_profile_id` field, and that value can't be cleared. Seeing the ID there doesn't mean that the delete failed.